The AI-assisted label in the legal-clinic plugin (anthropics/claude-for-legal) is fixed text that the output safeguards, written into the plugin config by the `cold-start-interview` skill, require on every output:

```
[AI-ASSISTED DRAFT — requires student analysis and attorney review]
```

The same safeguards call for ethical reminders calibrated to the task at hand. The example given is that outputs of `/draft`, the plugin's document drafting command, remind users about ABA Formal Op. 512 supervision requirements.